A vineyard-tour booking app has passed every test login, its homepage domain is verified, and the developer still can't get the submission to Anthropic out of the Claude Console. Switching between workspaces hasn't helped. The organization's default workspace is in the EU.

That location is the cause. For Sign in with Claude, which is in beta, the Console sends reviews only from the organization's default workspace, and when that workspace is in the EU, it can't send an OAuth app for review. The limit also applies later to changes that need review, such as a new name or logo on a live app.

The way forward is to contact Anthropic support at https://support.claude.com/en/articles/9015913-how-to-get-support. While the app remains in testing, the people on its **Test users** list can keep signing in.